**Silence in a Slack Connect channel your workspaces don't host**

When a channel shared with another company through Slack Connect isn't hosted by any workspace of yours, mentions of `@Claude` can go unanswered with no notice at all, although Claude has been turned on for Slack Connect. The cause is the combination of that hosting arrangement with how Claude Tag was installed: once for the entire Enterprise Grid organization rather than per workspace. This case is known as an Enterprise Grid organization-level install.